**Self-test on Claude Opus 4.6 and its neighbors, with answers**

**1. A 700,000-word transcript collection must fit one request. Is a 1M-token window enough?**
On Claude Opus 4.6 it is approximately enough, since models older than Claude Opus 4.7 fit about 750k words in 1M tokens. The current tokenizer, which arrived with Claude Opus 4.7, fits roughly 555k words or 2.5M Unicode characters in the same window, so the collection would be too large there.

**2. Which ID selects Claude Opus 4.6 in a Converse call on Amazon Bedrock?**
`global.anthropic.claude-opus-4-6-v1`. Converse and InvokeModel both belong to the `bedrock-runtime` endpoint. Claude Platform on AWS is a different route and takes `claude-opus-4-6`, as do the Claude API, Microsoft Foundry and the two Google Cloud offerings.

**3. Name the current models whose adaptive thinking is always on.**
Claude Fable 5.2, Claude Opus 5.6 and Claude Sonnet 5.6. Adaptive thinking lets the model decide how much to think. Claude Haiku 5.5 supports it too, but is not marked always on.

**4. Which of those four current models defaults to `high` effort on the Claude API?**
Claude Fable 5.2. Effort is the parameter that steers adaptive thinking, and the default is `medium` for Claude Opus 5.6, Claude Sonnet 5.6 and Claude Haiku 5.5.

**5. What does `output-300k-2026-03-24` do, and for which models?**
It is a beta header that lifts output to as many as 300k tokens on the Message Batches API, not on synchronous calls. It covers five Opus models (4.6, 4.7, 4.8, 5 and 5.5), three Sonnet models (4.6, 5 and 5.5) and Claude Haiku 5.5.